Removing a saved claude.ai login from Claude Code, for instance when moving to an LLM gateway credential, has a side effect for API key users. The command that clears the login, `/logout`, wipes an API key's approval at the same time. A gateway key held in `ANTHROPIC_API_KEY` that you had already approved therefore needs a fresh approval afterward.